**Don't authenticate tool output by a label that users can read**

Anything that Claude writes in a response or in thinking can be seen by whoever has access to that output, including an application's users. One thing that may show up there is the short reference that the Claude API assigns to each async tool call. Since the value can be exposed this way, it is no evidence of a genuine result. Late results, the outputs sent after a call was answered as running, are tool output that the application handles as untrusted.